A language-tutoring app pushes Claude requests through its own job queue, which already reschedules failed work. The developer notices that each failure takes several attempts to surface, and wants the queue alone to decide when to try again.

In the Anthropic Python SDK for the Claude API, `max_retries` sets how many times a failed request is retried. The default is 2, and `max_retries=0` disables retries. It can be set on the client, or for a single call through `with_options()`, which leaves the client unchanged:

```python
import anthropic

client = anthropic.Anthropic(max_retries=0)

client.with_options(max_retries=5).messages.create(
    model="claude-opus-5-6",
    max_tokens=1024,
    messages=[{"role": "user", "content": "Hello"}],
)
```

Queue workers use `client` directly and get no SDK retries. The call shown, which runs outside the queue, is allowed up to 5.